A remote MCP tool, once its server is connected, is triggered the same way as any other tool on the Claude API. The term means a tool made available by a remote MCP server, which a company deploys and a developer connects to through the Anthropic MCP connector API. Claude's decision about when to use such a tool follows the triggering behavior common to all tools. The server should be a trusted one, with security practices and terms reviewed before connecting.